**Q: When an MCP tool call runs as a task, is the final outcome different from what a direct call would have given me?**

It is the same outcome. Under SEP-2663, the MCP Tasks Extension proposal created 2026-04-27, the polling method `tasks/get` returns exactly what the underlying request would have returned, placed in one of two task fields.

If the request resulted in a JSON-RPC error, the task uses `failed` status and its `error` field MUST contain that error. If the request completed with a result, the task uses `completed` status and its `result` field MUST contain that result. The second case includes tool results with `isError: true`.

Changes made after SEP-2663 became Final appear in the current MCP specification.